No approval is requested before this cash forecast is generated, because the skill behind it only reads data. What the owner gets instead is a reminder after delivery that names the sources used, states that the forecast is not a substitute for accounting advice, and tells them to verify with their bookkeeper before making financing decisions. That is how approval gates are handled in cash-flow-snapshot, part of Anthropic's small-business plugin.